The tabular-review skill's Excel Output Spec in anthropics/claude-for-legal says of its formula injection defense, "This is not optional." The defense means neutralizing untrusted cell text so that a spreadsheet does not run it as a formula. The spec's reason is that a spreadsheet the user opens in Excel that triggers a macro or exfiltrates data via DDE is a supply-chain attack on that user.